You pass `--base-url` to an `ant` command while Claude Platform on AWS is the active credential, and requests keep going to the same AWS gateway. Exporting `ANTHROPIC_BASE_URL` makes no difference either. That is expected: the Anthropic CLI (1.42.0 or later for AWS, newer for `ant apply`) doesn't use those two overrides there. To point it at a different gateway URL, pass `--aws-base-url` or set `ANTHROPIC_AWS_BASE_URL`.